Sometimes the route to a result matters as much as the result. A person might ask Claude to list the options first, compare them against a chosen framework second, and only then make a recommendation. Instructions of this sort set the methods, frameworks or steps for a task and shape how Claude thinks about it. In the AI Fluency Framework from Claude Academy, they are called Process Description.